**Getting compaction in a Python, C#, Go, Java or PHP tool runner**

A tool runner loop written with the Claude API SDK for C#, Go, Java, PHP, or Python v1.0 and later has no client-side way to compact its history through `compaction_control`. Compaction can still happen on Anthropic's servers, triggered at a token threshold, and it is compatible with the tool runner. The developer enables it through the request's `context_management` parameter by passing the edit named `compact_20260112`.